N calls against 1 call is the gap between looping over user IDs with `getUser(userId)` and requesting a page of users from a Zoom list endpoint. The single-call version looks like this:

```javascript
const users = await listUsers({ page_size: 300 });  // 1 API call
```

Using list endpoints with pagination rather than fetching items individually is the practice that the rate-limits reference of the Zoom plugin (Anthropic's knowledge-work-plugins repository) calls "Batch Operations".